# Worked example: assigning Compliance API scopes to three jobs

A Claude Enterprise team has three scheduled jobs that call the Compliance API. Each job will get its own Compliance Access Key, created in claude.ai, and the task is to pick scopes (the permissions a key carries).

**Job A lists roles and effective organization settings.** Organizations, roles, groups, and effective organization settings all fall under `read:compliance_org_data`.

**Job B reads projects with their attachments and deletes some content.** Projects and project attachments sit under `read:compliance_user_data`, alongside chats, files, sessions, users, and group members. Since this job deletes, it needs `delete:compliance_user_data` too.

**Job C lists groups and then the people in them.** The two halves belong to different scopes: groups need `read:compliance_org_data`, and group members need `read:compliance_user_data`.

The team records the result in its own Python configuration:

```python
JOB_SCOPES = {
    "settings_inventory": ["read:compliance_org_data"],
    "project_cleanup": [
        "read:compliance_user_data",
        "delete:compliance_user_data",
    ],
    "group_listing": [
        "read:compliance_org_data",
        "read:compliance_user_data",
    ],
}
```

One engineer asks whether a Console Admin API key, created in Claude Console, could serve any of the three. It cannot. Only a Compliance Access Key can carry the scopes these endpoints require, and a Console Admin API key calling a content or directory endpoint receives a 403 naming the missing scope. Listing chats, for instance, returns a `permission_error` with the message `Missing required scopes. Got: ['api:admin', 'read:compliance_activities'] Needed one of: ['read:compliance_user_data', 'read:org_audit']`.